Paying $40 per million output tokens and $8 per million input tokens on Claude Opus 5.5 or Opus 5.6 buys up to 2.5x higher output speed. The same speed option costs $50 output and $10 input on Claude Opus 5 (research preview), and $80 output and $16 input on Claude Fable 5.2 or Claude Mythos 5.2. Other modifiers build on these figures: the 1.1x data residency multiplier turns $40 into $44, and prompt caching multipliers apply on top too. These are the fast mode rates.